**Most of what I do all day is on sites where I have to log in. If my company turns on the built-in browser in Claude Desktop on third-party (3P), can Claude help me on those pages too?**

Yes, after you approve the site. The built-in browser adds a Browser pane where you sign in to sites. Once you have approved a site, you can work with Claude on its pages as they appear to you, and that includes the pages behind your sign-in. Anthropic's Claude changelog stated this on Sep 17, 2026 for Claude Desktop on third-party (3P), which sends model inference through a provider your organization configures. Your admins can also choose which sites Claude may open.